A chat metadata update in the Claude Compliance API activity feed that names no acting software is not proof that a human made the change. The feed marks renames done with Claude's built-in chat-renaming tool and leaves the marker off in other cases, so a missing marker says nothing firm about who acted. The marker is `acted_through`, found on `claude_chat_updated` entries from `GET /v1/compliance/activities`. Its possible values are `claude_tool`, `unspecified` and null, and that set may grow over time.